**The vision-impaired viewers instruction in the slide narration prompt**

The Claude Cookbook's prompt for narrating a slide deck PDF with `claude-sonnet-5-5` on the Claude API includes two instructions aimed at completeness. The first says that some viewers are vision-impaired and will not know any number that goes un-narrated. The second asks for excruciating detail on each page, with every visual element and number described.

```text
Do not leave any details un-narrated as some of your viewers are vision-impaired, so if you don't narrate every number they won't know the number.
```

```text
Use excruciating detail for each page, ensuring you describe every visual element and number present.
```